Of the two claims that Anthropic requires beyond the JWT-SVID spec, a SPIRE operator configures only one. SPIRE adds `iat` to its signed workload tokens without any setting. The `iss` claim has to equal the `issuer_url` registered for the federation issuer in Anthropic's Workload Identity Federation, which in `discovery` mode is the discovery endpoint's public URL. If `https://oidc-discovery.prod.example.com` is registered, SPIRE Server gets the same URL through its `jwt_issuer` setting:

```text
server {
    jwt_issuer = "https://oidc-discovery.prod.example.com"
    # ...
}
```